**kube-router: an example of a plugin that lets pings past policies**

kube-router, as used in k3s, belongs to a group of Kubernetes network plugins that don't hold pings to network policies. For self-hosted Claude Managed Agents, the consequence is that code in a sandbox pod can pack data into a ping and send it to any address. No value of `egress.mode` prevents it: `closed`, `gateway` and `publicInternet` are all affected. The leak remains until you drop echo requests, the packets that `ping` sends, on the nodes that run sandboxes.